For a newsroom tool, a developer wants a progress panel that labels each web search as pending or done. She hunts through the response for a status flag and finds none.

The Claude Messages API has no such flag on a waiting server tool call. A server tool, such as web search, can be left waiting when Claude calls it in parallel with a tool that your code runs. In the resulting `tool_use` response, the waiting call is a `server_tool_use` or `mcp_tool_use` block with no result block, and nothing else marks it.

The way to tell is by matching IDs. After a server tool runs, its result block, such as `web_search_tool_result`, holds the call's `id` in its `tool_use_id` field. The panel shows a call as pending until a result block with a matching `tool_use_id` appears, which happens in a later response.